While reviewing a circuit-design assistant, an engineer asks whether shortening the history will invalidate Claude's earlier reasoning. The app uses compaction on demand, the Claude API beta feature (header `compact-2026-09-04`) that swaps older turns for a server-written summary when the app requests one.

On models with preserved thinking, turns kept after on-demand compaction keep their thinking under certain conditions. Those conditions matter only when both of these hold on such a model:

- The app sends thinking blocks back.
- The app keeps recent turns word for word, or compacts in the background.

Today the assistant summarizes the whole conversation while the user waits, so the conditions can be skipped. If the team later keeps the last few design exchanges verbatim and returns thinking blocks, it must meet the conditions described under "Compaction and preserved thinking" in the Claude Platform documentation.